# Five beliefs that no longer hold in the Python `anthropic` SDK v2

Python SDK v2 targets Claude API version `2026-10-21`. Check these assumptions when upgrading from v1.

**"A key and a token can share one client."** In v1, `Anthropic(api_key=key, auth_token=token)` sent `X-Api-Key: <key>` and `Authorization: Bearer <token>`. In v2 that line raises `ValueError`.

**"Conflicting credentials raise `TypeError`."** That was v1, and only for two of `credentials`, `config` and `profile`. In v2, two or more of `api_key`, `auth_token`, `credentials`, `config` and `profile` raise `ValueError`, in the constructor or in one `copy()` or `with_options()` call. `None` is not counted.

**"A copy keeps everything from the original."** A credential passed to `copy()` or `with_options()` replaces the client's own, whichever kind either one is. A base URL and headers that came from the old credential's config or profile are dropped with it, and those of the new credential apply. A base URL that you passed yourself survives.

**"Every client class rejects two credentials."** The platform clients follow their own rules. `AnthropicAWS` accepts `auth_token` next to `api_key`, raises nothing, and sends the key.

**"A gateway token plus an API key is now impossible."** The setup still works when the key is set as a default header:

```python
client = Anthropic(
    auth_token=gateway_token,
    default_headers={"X-Api-Key": api_key},
)
```

The gateway has to remove the `Authorization` header before forwarding, since the Claude API expects one credential for each request.